Telling a conversation summary apart from reply text in a streamed Claude Messages API response means branching on block and delta types. With beta threshold compaction in the Python SDK, reply text arrives as `text_delta`, and the final accumulated message is appended as the assistant turn afterward. The summary is read from `delta.content`, guarded with `or ''`, on the delta type `compaction_delta`.

```python
client = anthropic.Anthropic()
messages = [{"role": "user", "content": "Help me build a web scraper"}]

with client.beta.messages.stream(
    betas=["compact-2026-01-12"],
    model="claude-opus-5-6",
    max_tokens=16000,
    messages=messages,
    context_management={"edits": [{"type": "compact_20260112"}]},
) as stream:
    for event in stream:
        match event.type:
            case "content_block_start":
                if event.content_block.type == "compaction":
                    print("Summary block opened")
            case "content_block_delta":
                delta = event.delta
                match delta.type:
                    case "text_delta":
                        print(delta.text, end="", flush=True)
                    case "compaction_delta":
                        summary = delta.content or ''
                        print(f"Summary length: {len(summary)} chars")

    message = stream.get_final_message()
    messages.append({"role": "assistant", "content": message.content})
```